**Marking parameters as mandatory in a C# tool**

*My multiplication tool needs both numbers every time. How do I declare the two parameters and say they're mandatory? Claude C# SDK, beta tool runner.*

Spell out the JSON schema yourself in the `InputSchema` of the `BetaTool` that serves as the `Definition` of your `BetaRunnableTool`. Its `Properties` member is a `Dictionary<string, JsonElement>`: the key is the parameter name, and the value is that parameter's schema, which you can build from an anonymous object with `JsonSerializer.SerializeToElement`. The mandatory part is separate. List those names in `Required`.

```csharp
InputSchema = new InputSchema
{
    Properties = new Dictionary<string, JsonElement>
    {
        ["a"] = JsonSerializer.SerializeToElement(new { type = "number" }),
        ["b"] = JsonSerializer.SerializeToElement(new { type = "number" }),
    },
    Required = ["a", "b"],
},
```

To describe a parameter, add a `description` member to its anonymous object next to `type`.